**Is a 28-day-old object gone for good on day 28 in Cloud Storage?**

*I assumed deletion and permanent removal were one step. For the encrypted EFS data in our Google Cloud Storage bucket, is that so?*

They are two steps. When your customer-owned storage for Enterprise Frontier Safeguards (EFS, in beta) is a Google Cloud Storage bucket, the bucket's own lifecycle rules delete each object of Sealed Safety Data after it is 28 days old. The rules then permanently remove the object at least a day later. Permanent removal therefore trails the deletion, and "at least a day" is a minimum, so don't read it as exactly 24 hours. Sealed Safety Data is the category holding prompts, responses, and model reasoning, encrypted in Anthropic's format for automated safety monitoring.